**When a user profile response doesn't match the Ruby SDK's types**

A beta user profiles response that comes back in a format the Ruby types don't describe can be the result of a dated beta value left in the request. With Anthropic Ruby SDK 2.18.0 (2026-12-07), the API answered in an older format whenever the caller asked for one, and the SDK's types covered only the newer shape. The two values that triggered this were `user-profiles-2026-08-18` and `user-profiles-2026-09-04`.